**Rendering jobs that the trace can't see**

An animation studio has a Claude Managed Agents agent that runs render scripts on the studio's own hardware. Its traces show the agent's model requests, but nothing for the scripts themselves.

The studio is using a self-hosted sandbox, so its sandbox executes the tools. For that reason the tool spans, the OpenTelemetry records of each tool run, come from the Anthropic SDK instead of the Claude API. The environment worker in the Python, TypeScript, and Go SDKs emits them.

Two things are needed. First, set up SDK tracing in the process that runs the worker: install the SDK, register a tracer provider (the object that creates spans and hands them to an exporter), point an OTLP exporter at the observability platform, and configure the SDK options. Second, allow network traffic from the sandbox to that platform or to an OpenTelemetry Collector.